Lyrics are the problem for a songwriting collaborator app. After a long session is condensed, the chorus written two minutes ago exists only as part of a summary, and the musician wants the actual lines. The developer had passed the entire chat for summarizing and expected the newest part to be spared.

The Claude API summarizes every message included in a compaction request, recent or not. Preserving the chorus means never sending it in that request. This approach is keep-tail compaction (beta, header `compact-2026-09-04`, on supported models such as `claude-sonnet-5-6`).

The app splits its history into older turns and recent turns. It sends only the older ones with `"compaction": { "type": "summarize" }`. When the compaction block comes back, the app puts it in front of the recent turns, which remain exactly as they were in the history, chorus included.